**A shell command that doesn't run and raises no approval prompt**

When Claude attempts a shell command in the Claude tab of Claude Desktop and the command is stopped without anybody being asked about it, the Claude API may have flagged it. Sessions in **Manual** mode have their shell commands reviewed by the Claude API in Claude Desktop 19.28495.1 or later, on deployments that use the Claude API for inference. Under this Manual mode review, a flagged command is not executed, and nobody gets the chance to approve it.